The administrator of a research institute wants to show how much the lab staff use Claude's scientific tooling, yet a biologist who relies on it daily barely registers in the numbers. The institute has a Claude Enterprise plan, and the administrator is querying the legacy per-user report `GET /v1/organizations/analytics/user_usage_report` with a `read:analytics` key, filtered to the product value `science`.

That value stands for Claude Science, but it does not capture everything. Use of the Claude Science plugin in chat and Cowork can be reported under `chat`, `cowork` or `chat_cowork_unified` (Cowork's features inside claude.ai chat) instead. Removing the filter and adding `group_by[]=product` shows the biologist's usage across all of these values, so the administrator can see where it was recorded. Any new integration should use `GET /v1/organizations/analytics/usage` in the Usage and Cost Analytics API.